**Q: `default_config` vs `configs` on a Claude MCP toolset. What's the difference, and which one wins?**

They differ in scope. In the Messages API's MCP connector (beta), an `mcp_toolset` is the `tools` entry that configures one remote MCP server's tools. Its `default_config` object applies to every tool in that set. Its `configs` object targets individual tools: each key is a tool name, and each value is a configuration object for that tool. Where both set the same value, `configs` overrides the default. Either object may be omitted.

```json
{
  "type": "mcp_toolset",
  "mcp_server_name": "google-calendar-mcp",
  "default_config": { "defer_loading": true },
  "configs": {
    "create_event": { "defer_loading": false }
  }
}
```

Here `create_event` has `defer_loading: false`, so its description reaches the model from the start, while the server's other tools take `true` from `default_config`.